Memory use on Lucía's Redis server climbs every week, and she traces it to months of conversations from her recipe-planning agent. She had assumed that old ones would disappear by themselves.

Her agent uses the reference `RedisSessionStore` from the Claude Agent SDK for Python, an example `SessionStore` adapter (not packaged, not maintained as production code) that mirrors session transcripts to Redis. This adapter never expires keys on its own. To age transcripts out, Lucía configures Redis key expiration, for instance a TTL through `EXPIRE` in a subclass, or schedules a sweep over the prefix she gave the store.

The adapter does implement `delete()`, which cascades to a session's subpath lists (subagent transcripts) and its index entries. It runs only when her code invokes `delete_session_via_store()` from the SDK, so it is no substitute for a retention schedule.